A design studio's agent runs on very large monitors and returns captures at native size, counting on the service to shrink them. On the newest computer use version, those requests fail with a validation error.

The `computer_toolset_20260801` toolset rejects a screenshot or zoom image that exceeds the model's image limits. It does not downscale the image. Every model that supports the toolset accepts up to 2,576 pixels on the long edge and 4,784 visual tokens in total, calculated as `⌈width / 28⌉ × ⌈height / 28⌉`, or approximately 3.75 megapixels.

The studio's application must resize each image to fit before returning it in a `tool_result`. It must also keep the scale factor. Claude's coordinates are in the pixel space of the full-display screenshots it receives, so they have to be scaled back to the real screen before each click.